Kwame, a QA engineer, needs fake data to test a webhook status page offline. His hand-made fixture stores the events as one comma-separated string and the on/off status as a boolean, and he doubts that it matches the real thing.

The Claude API's example response for Get Organization Webhook Endpoint, the beta operation that fetches an organization-owned webhook endpoint by ID, shows different shapes. This excerpt has the relevant fields:

```json
{
  "created_at": "2019-12-27T18:11:19.117Z",
  "enabled_events": [
    "external_key.failed"
  ],
  "state": "disabled",
  "updated_at": "2019-12-27T18:11:19.117Z"
}
```

`enabled_events` is an array of event names, `state` is a string with the example value `"disabled"`, and `created_at` and `updated_at` are timestamps. Kwame reshapes his fixture to match. Live calls to `GET /v1/organizations/webhooks/{webhook_endpoint_id}` need `anthropic-beta: webhooks-2026-10-07` and an organization that Anthropic has enabled, or they return `404`. Organizations with HIPAA readiness enabled are excluded.